Raj built a two-stage job for a property management company: one script has Claude create tenant statements and stores their IDs, and another fetches them at the end of the week. The second stage now reports `Error retrieving file: File not found`. The statements come from Claude Skills (beta) and are fetched through the Files API, using the `file_id` that identifies each generated file. The Claude Cookbook notebook "Introduction to Claude Skills" (October 2025) warns that these files may have a limited lifetime on Anthropic's servers, so they should be downloaded immediately after creation. Raj moves the download into the first script. Two more things are worth checking for this error: that the `file_id` was correctly extracted from the response, and that the Files API beta appears in the `betas` list of his Anthropic Python SDK call:

```python
betas=["code-execution-2025-08-25", "files-api-2025-04-14", "skills-2025-10-02"]
```